**I made my loop interruptible while it holds Claude's `wait` call. Does that cover everything for a chat app that uses async tools?**

That covers one of two places. An async tool loop on the Claude Messages API can be waiting on a running tool call in two states:

- **During a hold.** Claude called the wait tool, and your application leaves that call unanswered until a result arrives or the time limit passes.
- **After Claude ended its turn.** No wait call is pending, but a tool call is still running, and the loop is waiting to send its late result.

A loop that accepts new user messages should stop waiting in both states when the user sends one. The waiting happens entirely in your application, so your code has to end it.